**Q: I'm looking at Anthropic's re:Invent 2025 coding agent demo. I assume the Canopy spec has the agent hand-write TypeScript interfaces for issues and projects, then add validation separately?**

It works the other way around. The Canopy build plan, `prompts/canopy/BUILD_PLAN.md` in the archived GitHub repository `anthropics/riv2025-long-horizon-coding-agent-demo`, is a project specification for a JIRA-like project management application. It specifies a file, `shared/src/types.ts`, in which every TypeScript type is derived from a Zod schema and none is written by hand. The file opens with this comment:

```typescript
// shared/src/types.ts — ALL types derived from Zod schemas, NEVER manually defined
```

The Zod schemas define the API contract, and the types follow from them. The repository was built for the AWS re:Invent 2025 demo, is no longer maintained and is provided as-is for reference.